Testing a checkout page on his laptop, a QA engineer named Oren finds that his agent's visit to `localhost:3000` is refused. He had copied `example_policy`, the sample allowlist for the browser toolset (`browser_toolset_20260801`) in the Anthropic Python SDK, and passed it as `url_policy`, the check on each `navigate` address. The sample detects a scheme with this pattern:

```py
re.match(r"[a-z][a-z0-9+.-]*:", url, re.I)
```

A bare `localhost:3000` matches, so `localhost` is read as a scheme, and anything other than `http` or `https` is refused.

The surprise is a sign of the sample's limits. Before Oren's team deploys the agent, it needs a production `url_policy` that parses the address the way a browser reads it and accounts for the many spellings that one host or IP address has. The SDK ships no URL policy, so writing that function is the team's job.